**How to set up the Sisense MCP connector for Claude**

Sisense MCP is a connector in the Claude marketplace that links Claude to an organization's Sisense analytics. Once it is connected, people can put questions to governed company data in plain language, and the answers rest on the models that their data team maintains. They need no query language and do not have to search through dashboards. Setup takes three steps.

**1. Confirm the user's prerequisites.** The person connecting needs a Sisense account, and that account must be on an instance where Sisense Intelligence (Cloud-Linked Features) is enabled. The person also needs access to the data that the questions will be about.

**2. Have an admin change one setting first.** An administrator adds this entry to Sisense's CORS allowed origins:

```
https://*.claudemcpcontent.com
```

If the entry is missing, charts and dashboards do not render in Claude, and users receive text only.

**3. Connect by the route that fits the deployment.** The route depends on how Sisense is hosted.

- Customers on Sisense Managed Cloud use the "Add to Claude" option on the marketplace listing. That option works only for Sisense Managed Cloud.
- Self-hosted customers add a custom connector and supply their own `/mcp` URL. The listing points them to this Sisense documentation page:

```
https://docs.sisense.com/main/SisenseLinux/mcp-connect-ai-agent.htm
```

A company that runs Sisense on its own therefore skips "Add to Claude" and uses the custom connector, while a Managed Cloud customer can connect from the listing.